A rail operator's staff assistant begins every chat with a long, fixed fare rulebook, which the developer has already marked for caching by hand. The conversation after it keeps growing, and he would like that part handled without more bookkeeping. He has two worries: losing the hand-placed marker, and whether the option exists both on the Claude API and on Microsoft Foundry, since the team deploys to each.

Automatic caching for the Messages API, launched on February 19, 2026, answered both. It was available on the Claude API and Microsoft Foundry at launch. It also worked alongside existing block-level cache control, meaning markers set on individual content blocks, for fine-grained optimization. He could leave the rulebook's block-level marker in place and add a single `cache_control` field to the request body, which cached the last cacheable block and moved the cache point forward as the chat grew.